An open-source maintainer tells a friend that his project's code has been read by so many reviewers over the years that nothing serious can be left in it. The friend, who works in security, disagrees and wants a concrete counterexample. Jason Clinton, Anthropic's Deputy CISO, gives one in his CISO guide to agentic AI. He reported that frontier models such as Claude Mythos Preview and Claude Mythos 5 were already finding serious vulnerabilities that years of human review had missed, including in OpenBSD, the Linux Kernel and Mozilla Firefox. Clinton calls this a serious risk to any GRC program, and says that closing vulnerability gaps and preparing for the coming wave of exploits should be a top priority.